**We have a test that sends a bogus model name and expects a 400. It passed against the Claude Enterprise reports and fails on `/analytics/usage`. Bug?**

That's an intended difference. The legacy Claude Enterprise usage and cost reports reject an unrecognized name in `models[]` with a 400 error. The Usage and Cost Analytics API (beta) doesn't reject it; the unknown name simply matches nothing, on both `/analytics/usage` and `/analytics/cost`.

Update the test to expect no rows for that name. Since a misspelled model name no longer produces an error, check names in your own code if you relied on the 400 to catch typos.